# Design note: can our teams rely on the Claude Code advisor?

**Context.** Some teams want a stronger model's input on large refactors. Claude Code's advisor tool offers this by letting the main model consult a second model mid-task. It is deprecated, turns off in January 2027, and its behavior, pricing, and availability may change.

**Who can use it.** Teams on the Anthropic API qualify. Teams on Claude Platform on AWS or Claude Models on Google Cloud (Anthropic managed) qualify once they run Claude Code v2.1.300 or later. Teams on Amazon Bedrock, Google Cloud's Agent Platform, or Microsoft Foundry can't use it.

**Main models.** The session's main model has to be Fable, Opus 4.6 or later, Sonnet 4.6 or later, Haiku 4.5, or Haiku 5.5. Haiku 4.5 can call an advisor but can't act as one.

**Budget effect.** Advisor calls add to the main model's usage, consuming tokens at the advisor model's rates. API-billed accounts pay the advisor model's input and output rates. On subscription plans the usage counts toward plan limits, with one exception: on plans where Fable usage bills to usage credits, a Fable advisor bills there too.

**Options compared.**

| Approach | Stronger model runs | Trigger |
| - | - | - |
| Advisor tool | At decision points mid-task | Claude calls it when it needs guidance |
| `opusplan` | In plan mode, within `opusplan` limits, before a switch to Sonnet for execution | The user enters plan mode |
| Subagent with `model` set | Through the entire delegated subtask | Claude delegates, or the user invokes it |
| `/model` | From the next request onward | The user switches models |

**Decision.** Claude Code has been optimized to run without the advisor, so teams will choose a single strong model with `/model`.